An `--on-work` script receives input from `ant beta:worker poll` through two channels in self-hosted Claude Managed Agents (beta). The claimed work item arrives as JSON on standard input, and session details arrive as environment variables. The poller sets `ANTHROPIC_SESSION_ID`, the session that the work item represents, and `ANTHROPIC_WORK_ID`, the claimed work item. It also passes along `ANTHROPIC_ENVIRONMENT_ID` and `ANTHROPIC_ENVIRONMENT_KEY`. The script is called for each claimed item instead of tools running in process.

```bash
ant beta:worker poll --on-work ./handle-work.sh
```